**Q: Does the Claude Desktop export move my Code sessions with their repos?**

It moves the history and leaves the folders. For Claude for Government, the export zip file includes the history of Code sessions in the date range you select, archived ones included. Copy the folders you work in to the same place on the new computer yourself, open each one in Code, and select **Trust workspace**. Do this before you import the zip file.

There is one exception to watch for. A Code session that you started without choosing a folder doesn't move at all. Save any files you need from those sessions before you give up the old computer.